**Q: For the Claude plugin directory's npm lockfile form, my `package.json` has the same name as the server package. That identifies it well enough, doesn't it?**

No. Naming your own `package.json` after the package doesn't count. The npm lockfile form, which applies when an organization with Verified status starts an MCP server with `npx -y <package>@1.2.3`, needs the package listed under `dependencies` at that same exact version:

```json
{
  "dependencies": {
    "<package>": "1.2.3"
  }
}
```

The package must appear under `dependencies` only and under no other list in the file. `package.json` also can't contain `overrides` or `resolutions`. Keep it together with a matching `package-lock.json` in the root of the plugin folder.